A podcast-production assistant built on Claude Haiku 5.5 and the Messages API keeps one conversation open all day while an editor works through episode after episode. By afternoon the cost of each request has jumped sharply, even though most of the prompt is being read from the cache.

The cause is long context pricing. With Claude Haiku 5.5 on the Messages API, once a prompt passes 100,000 tokens, every token of that request costs 5 times as much. The multiplier covers the whole request, output included. Caching does not keep a prompt under the line, because cache reads and cache writes count toward the 100,000.

The remedy is to compact the long conversation between tasks, shrinking it before the prompt passes 100,000 tokens. For this assistant, the gap between one episode and the next is the natural place to do it.